**I missed Code w/ Claude 2026 Tokyo. Was anything recorded?**

Yes, recordings were made at Code w/ Claude 2026 Tokyo, and they are available to replay. The event's page on claude.com names three kinds of recorded material: keynotes, demos, and conversations with the teams behind Claude. It describes them as "Recorded at Code w/ Claude 2026 Tokyo and ready to replay." Someone who did not attend in person can therefore still watch that content after the event.